**The paging token from the Compliance API's organization list looks like base64. Could I decode it and build my own to skip ahead?**

Don't. The `page` parameter of `GET /v1/compliance/organizations` in Anthropic's Compliance API expects an opaque token, meaning a string that you pass back exactly as you received it in a previous response's `next_page` field. A value such as `cGFnZV90b2tlbl9leGFtcGxlXzE3MzQ1Njc4OTA=` may look decodable, but clients should not parse or interpret its contents, because the format may change without notice. Code that depends on the token's inner structure could stop working after such a change. Store the string as is and send it unchanged on the following request.